**Q: Our deployment template has `ANTHROPIC_WORKSPACE_ID=default` for Claude API federation. I assumed that was the recommended way to target the main workspace. Should I copy it into new services?**

Don't copy it, because that form is deprecated. In Workload Identity Federation (WIF), which exchanges an identity provider's JWT for an Anthropic token, the literal `default` is still accepted and selects your organization's Default Workspace. That holds both for the `ANTHROPIC_WORKSPACE_ID` environment variable and for the `workspace_id` field of `POST /v1/oauth/token`.

The preferred value is the Default Workspace's own tagged ID, which has the same `wrkspc_...` form as any other workspace ID:

```bash
export ANTHROPIC_WORKSPACE_ID="wrkspc_..."
```

Use that ID in new services, and replace `default` with it in the existing template.